Scripts at a small online bookstore draft product blurbs through `ant`, Anthropic's command-line tool for the Claude API. The maintainer installed it with curl months ago and now has two questions. How does she bring her laptop up to date, and how does she put one exact release on the build server?

For a curl installation, updating means rerunning the original install command:

```bash
curl -fsSL https://platform.claude.com/install/ant.sh | sh
```

To get a particular release, she picks a version from the GitHub releases page at github.com/anthropics/anthropic-cli/releases and adds it to the end of the command. This example installs 2.24.0:

```bash
curl -fsSL https://platform.claude.com/install/ant.sh | sh -s 2.24.0
```

She can check either machine afterward with `ant --version`.